**A channel we share with a partner company got set up in Claude Tag with guest policy `restrict`. Claude is off there and read-only mode is on. How did that happen?**

You have hit a special case for Slack Connect channels, which are channels shared with another organization. Normally, adding Claude to a channel in Slack doesn't set the channel up where Claude is off. For a Slack Connect channel, adding Claude can set it up anyway, and read-only mode doesn't stop it.

The trigger is that Claude can't confirm that a full member of your organization added it. In that case the channel stores the guest policy `restrict`, which matches what you found. This rule is part of the Claude Tag API beta for Claude Enterprise organizations.